A solo developer has an agent that can search the web and read its own files, but she keeps pasting commit logs into it by hand, and she would eventually like it to see GitHub too. The missing piece is a Model Context Protocol (MCP) server. MCP is an open-source standard for AI-tool integrations.

The Claude Cookbook's Observability Agent notebook (September 12, 2025) uses the `claude_agent_sdk` Python package, which it calls the Claude Code SDK, and proceeds in two steps. It begins with local Git operations through the Git MCP server, then widens to the whole GitHub platform through the GitHub MCP server. A server is defined as a dictionary:

```python
git_mcp = {
    "git": {
        "command": "uv",
        "args": ["run", "python", "-m", "mcp_server_git", "--repository", git_repo_root],
    }
}
```

Here `git_repo_root` must be a valid Git repository path. Server dictionaries go to `ClaudeAgentOptions` as `mcp_servers`.